An instructor preparing a bioinformatics workshop needs a real dataset to show students how one public accession can gather several studies under it, and where its raw runs are actually found.

The GEO/SRA data acquisition reference of the nextflow-development skill, in the bio-research plugin of anthropics/knowledge-work-plugins, supplies an example. GSE110004 is a GEO SuperSeries, meaning a series that contains multiple SubSeries, and it links to BioProject PRJNA432544. That link is what the skill's `sra_geo_fetch.py` tool follows. After recognizing a SuperSeries, it finds the linked BioProject accession and fetches all SRA runs from there, so for GSE110004 the runs come from PRJNA432544.

The same accession serves as the reference's complete worked example, a yeast RNA-seq reanalysis. The instructor can have students start with the study information:

```bash
python scripts/sra_geo_fetch.py info GSE110004
```